Two teams at a retailer share one library for retrying refused requests on a second model. The product-description generator runs on Claude Models on Google Cloud (Anthropic managed), and the returns assistant runs on Claude Models on Google Cloud (Google managed). The library's maintainer assumes that one cloud means one set of rules for getting the cheaper retry.

The cheaper retry is fallback credit, a beta Messages API feature in which a refusal's token spares the retry from paying to cache the conversation twice. Its headers depend on who manages the offering. The Anthropic managed offering takes any of four: `fallback-credit-2026-07-01`, `fallback-credit-2026-06-01`, `server-side-fallback-2026-07-01` or `server-side-fallback-2026-06-01`. For the Google managed offering, only the two `fallback-credit-*` headers are listed.

A `server-side-fallback-*` header would therefore suit just the description generator. The maintainer sets `fallback-credit-2026-07-01` in the library, which both offerings accept, and sends it on initial requests and retries.